**Before I add the /call Me plugin to Claude, what does it run, where does it write files, and what does it talk to?**

/call Me, the Claude marketplace plugin that lets Claude call or text your phone, runs three kinds of things: a local MCP (Model Context Protocol) server, hooks, which are actions triggered by session events such as a session starting, and background monitors.

Its files are kept in one directory:

```
~/.aiphone
```

For network traffic, the plugin's marketplace listing says that it contacts only callmemcp.com. That statement is the listing's own claim about the plugin's behavior. Separately from these pieces, the plugin also needs the /call-me app.